**Q: I figured a replacement sandbox is basically a snapshot restore, with processes and memory edits intact. Is that right for self-hosted Claude Managed Agents?**

No, it isn't a snapshot. On Kubernetes and Docker Compose, a sandbox is stopped after about 1 hour, and the one that takes over the turn lacks two things you're counting on.

First, background commands are not restarted. A file watcher or test server that the agent launched earlier will not be running, and the agent has to start it again if it's still needed. Second, changes to memory stores that the old sandbox hadn't saved yet are lost.

What does survive is the content of `/workspace`. Your client receives no event when the switch happens, so you can't rely on a signal to trigger recovery steps.